Seeing which models are available and looking into task errors are two things a Runway developer can do with a Claude marketplace plugin. Both depend on connecting the plugin to the user's Runway Dev account, since inspection happens through that account link. The plugin that provides these inspection features shares the account's name: it is listed on claude.com as Runway Dev.